**Q: Ran `claude mcp add`, works locally, missing in cloud sessions. Why?**

The scope is the cause. At the default local scope, and at the user scope, `claude mcp add` writes the server to `~/.claude.json` on your machine. A Claude Code cloud session starts from a fresh clone of the repository and doesn't have that file.

Add the server at project scope instead. From the repository root, run the command with this flag:

```bash
claude mcp add --scope project
```

That writes the repo's `.mcp.json`, which you then commit. Servers in `.mcp.json` load if the session started with one repository and none was added since, except in Claude Tag sessions, cloud threads in a project, PR Steward sessions, and Approvals classifier runs.